**The `course_title` field of an Academy Enrollment**

`course_title` holds the current title, in English, of the Claude Academy course that an enrollment belongs to. The documented example response shows `"course_title": "Claude Code 101"`. The field is null when the course is no longer offered to the organization. It is part of each object returned by the Claude API's `GET /v1/organizations/academy/enrollments`, which accepts an Admin API key with the `read:academy` scope. The endpoint is for Claude Enterprise organizations only and excludes Claude Platform (Claude Console) organizations and those with HIPAA readiness enabled.